**Setting a passing score and a spending cap for plugin evals**

Out of the box, a Claude Code plugin eval has no cost cap and expects every case to score `1.0`. To bound spending, pass a dollar amount to `--max-cost-usd`; the check happens between runs, so reaching the amount prevents the next run, returns partial results, and produces exit code 2. To accept lower scores, pass a value from 0 to 1 to `--threshold`; one case under that value produces exit code 1. These are options of `claude plugin eval`, available since Claude Code v2.1.269.